Prospecting, outreach, deal strategy, call prep, pipeline management and personalized messaging are the jobs covered in Claude Cowork by the Sales plugin. Some users will find it missing because their admin manages plugins and it isn't available yet. They can still get an account brief, since the plugin is an optional starting point and an ordinary written request to Claude works without it.